**Q: I typed `rm -rf` as a rule in Claude Code's `/permissions` and it wouldn't accept it. What did I do wrong?**

The rule has no tool name. Claude Code would skip a rule like a bare `rm -rf` the next time it starts, so the rule would not be applied. Claude Code 2.1.332, released November 25, 2026, improved `/permissions` to refuse any rule that would be skipped at the next start and to show the reason.

A missing tool name is one example of such a rule. Read the reason that `/permissions` displays, correct the rule accordingly (here, by naming the tool it applies to), and add it again.